Counting fields is a quick way to check an image block before sending it to the Claude API from TypeScript. Two fields, `type` and `url`, make up a URL source. Three fields, `type`, `media_type` and `data`, make up a base64 source. The `media_type` field, for instance `"image/png"`, belongs to the base64 shape, alongside the encoded string in `data`. Either shape is assigned to the image block's `source` property.

```typescript
// two fields
{ type: "image", source: { type: "url", url: "https://example.com/image.png" } }

// three fields; imageData is a base64 string
{ type: "image", source: { type: "base64", media_type: "image/png", data: imageData } }
```